Claude Code may refuse a git command spelled with `-C` or with variables set in front of it, and in the Claude Security plugin's GitHub Action job the environment holds git's settings already. For those reasons the plain form, typed from the repository root, replaces any other spelling found in the plugin's texts. Listing files is done with `git ls-files`, and reading one at a revision with `git show <rev>:<path>` rather than `ls-tree`. Nothing is written through git. These read-only rules are set by the plugin's ci-review skill.